# Will a retry book the meeting room twice?

A scheduling assistant written in TypeScript uses the Claude API's beta tool runner, `client.beta.messages.toolRunner`, with `stream: true` and the model `claude-opus-5-6`. Its first turn calls a tool that reserves a room, and the tool completes. During the second turn the stream fails. The team wants to know whether recovery repeats the reservation.

It does not, provided the new runner is built from the old one's parameters:

```typescript
for (let attempt = 0; ; attempt++) {
  try {
    for await (const messageStream of runner) {
      const message = await messageStream.finalMessage();
      attempt = 0;
      // stop_reason checks
    }
    break;
  } catch (err) {
    // also rethrow the errors that the stop_reason checks raise
    if (err instanceof Anthropic.APIError || attempt >= 2) throw err;
    runner = client.beta.messages.toolRunner({ ...runner.params });
  }
}
```

After the failure, `runner.params` includes the finished reservation turn and excludes the failed one, which was never appended. The old runner is consumed and cannot be looped over again. Its replacement re-issues only the second turn.

Repetition is bounded too. The `for` loop is open-ended, but the `catch` rethrows once `attempt >= 2`, and `break` ends the loop on success. Because `attempt` returns to 0 whenever a turn completes, only back-to-back failures use up the allowance.

Preventing a bad reservation in the first place is a separate job with a fixed location. The line marked for `stop_reason` checks, in the outer loop right after `finalMessage()`, comes before the runner executes that turn's tools. A `break` or `throw` there means the booking tool is never invoked for that turn.